The `$ANTHROPIC_BASE_URL` variable stands in for the host when you run a cURL sample against a self-hosted Claude Managed Agents server. Wherever the sample shows `https://api.anthropic.com`, write `$ANTHROPIC_BASE_URL`. This matters, for example, when you archive or delete a session that uses a memory store. If you leave the original address in the command, you send your credential to Anthropic.